Each deploy at a car rental company produces the same support ticket: a branch manager adjusted Claude's model or instructions in claude.ai, and the edit has vanished. The developer would rather prevent the edits than keep explaining the losses.

The disappearance is expected. When Claude Tag is managed with Terraform, the next apply reverts changes made in claude.ai or Slack to `enabled`, `instructions`, `model`, `environment_id` and `guest_policy`. A setting that the configuration declares is restored, and one that it leaves out is cleared.

Claude Tag read-only mode addresses the cause. The developer asks an organization owner to turn it on. It stops most changes made outside Terraform, though not all, and it doesn't block the Anthropic provider, so applies continue to work. The Claude Tag API is in beta and available to Claude Enterprise organizations only.